Noor is designing a system that processes incoming vendor emails in several steps. She can't decide whether to fix the steps in advance or let Claude choose its actions, and her current single giant prompt is hard to manage.

The last topic module of the Claude Academy course "Claude on Google Cloud", called "Agents and workflows", deals with that decision. It teaches three workflow patterns: parallelization, chaining and routing. It then turns to agents, with lessons on agents and tools and on environment inspection. The closing lesson, "Workflows vs agents", compares the two approaches, which is the question Noor is weighing. The module's quiz follows, and after it comes the course's final assessment quiz. The course teaches Claude through Google Cloud's Vertex AI and uses Claude Haiku 4.5.